Claude Sonnet 5.5 reads a chess server's huge codebase on its own each quarter, and players keep reporting bugs that it missed. The maintainer can stretch the budget a little, though not to double.

Adding a stronger coordinator fits that limit. Claude Managed Agents offers multiagent orchestration (the `multiagent_20261001` type), in which an orchestrator calls subagents for parts of a job. On Anthropic's defect-search benchmark, Claude Opus 5.5 at `high` effort orchestrated Claude Sonnet 5.5 subagents at their default effort, one call per part and up to 25 at a time.

That pairing scored mean F1 0.831 for $139 USD per run, 7.1 points above Claude Sonnet 5.5 alone (0.760, $103 USD). Compared with Claude Opus 5.5 alone at `medium`, it cost 31% less and scored 0.4 points higher. The 95% interval on that gap runs from 1.1 lower to 1.9 higher, so it shows no clear winner.